An art print gallery sells through a simple catalog and has few other systems behind it. Its developer forked Claude for commerce, the open-source blueprint for shopping and merchant agents, and started deleting tool definitions and prompt sentences about services the gallery doesn't run.

The blueprint has configuration flags for this purpose. Switching off a system you don't have makes its tools and prompt lines drop out, so the manual deletions are unnecessary.

A first trial can be smaller still. The shopping agent reaches a business's systems through a backend interface that the developer implements over their own services, and a pilot can implement just search and product details and stub the rest. For the gallery, that means connecting the print catalog for those two functions and leaving placeholders elsewhere. The blueprint is a reference implementation to fork and adapt, not a supported product or hosted service.